**Q: My repo is empty, so there's no Anthropic import to detect yet. Can I call up the `claude-api` skill myself, and do I need exact syntax?**

Type `/claude-api` and the skill is invoked. Manual invocation works in any environment where the skill is installed, which includes Claude Code, where it's bundled. What follows the command is optional. You can leave it bare, add a subcommand, or describe your goal in plain prose:

```text
/claude-api
/claude-api managed-agents-onboard
/claude-api help me build a streaming chat app in Go
```

The skill gives Claude reference material for the Messages API and Claude Managed Agents (beta).